Chiara wants her pipeline to stop when her team's Server Card, the JSON document describing their remote MCP (Model Context Protocol) server, is hosted badly. She also wants the findings saved as a build artifact. Her first attempt to write them to a file with `--output` was refused.

The MCP Inspector CLI's `server-card/check` method exits `15` (`server_card_check_failed`) when any check fails. One example is `Expose-Headers` missing `ETag`, which means browser clients can't revalidate. Warnings don't fail the run. They include a wrong media type, plain HTTP and a different `Cache-Control`.

The report goes to stdout only, which is why `--output` is refused. Chiara redirects stdout to save it:

```bash
mcp-inspector --cli --method server-card/check https://example.com/mcp/server-card \
  --format json > card-report.json
```

To act on warnings as well, she has to read them from the saved report.